Developers familiar with the single-tool options `enable_zoom` and `display_number` should leave both out when declaring the computer toolset in a Claude Messages API request, since neither exists on a toolset entry. The job of controlling zoom falls to `configs.zoom.enabled`. The entry with type `computer_toolset_20260801` is limited to `type`, the optional `cache_control` and the optional `configs` object of per-member overrides.